**Q: My team had a busy week with lots of small wins, and I'd love to see them all in the company newsletter. Does the internal-comms skill say anything should be left out?**

It does. The company newsletter guide in Anthropic's internal-comms skill (anthropics/skills repository) tells Claude to avoid three kinds of content. The first is overly granular team updates, which the guide says to save for what it calls "3Ps." The second is information that is relevant only to small groups. The third is duplicate information that has already been communicated. A detailed rundown of one team's small wins falls under the first category, so the guide would direct it to 3Ps and keep it out of the company-wide newsletter.